Kwame owns a small design studio and is paying for an individual Claude subscription with a card that carries his personal name. He wants the invoices made out to the studio, and he had planned to attach a note to each one explaining that the expense belongs to the company.

Claude's billing settings make the note unnecessary. A business signing up for an individual paid Claude account can show a name on invoices other than the one tied to its payment method. While adding or updating the payment method in Settings > Billing, Kwame checks the "Use a different name on invoices" box. He then types the studio's name into the "Bill to" field so that it is reflected correctly on the invoice.

Timing matters here. Updates to billing details apply only to future billing cycles, and invoices that were already completed cannot be updated retroactively.